A science museum volunteer, Burak Molina, remembered seeing an Anthropic preview some months earlier in which Claude built pictures on the fly with no programming involved. When interactive charts began showing up in his Claude chats, he asked a colleague whether the two were related. They are. The preview was Imagine with Claude, which Anthropic had shown the fall before its March 12, 2026 announcement and described as a new way for Claude to build visuals in real time, without any code. The in-line interactive charts, diagrams and visualizations in Claude's chat conversations are a version of that feature, which Anthropic brought to chat in beta.